Flat-fee website audits leave a small consultancy a thin margin, so its developer wants each audit agent's spending limited. The first idea is to start every session uncapped and attach a limit once a job looks expensive.

Claude Managed Agents doesn't allow that order. Set the `budget` when you create the session, because it can't be added later.

With async tools turned on, the budget also isn't a hard ceiling. At the budget, new calls don't run. Scripts that the agent already has open, and their open calls, can continue, and a call that you allow still runs. The list cost can therefore pass the cap.

For the audit product, give each session a `budget` at creation, leave room between the cap and the amount that the fee can absorb, and remember that approving a waiting call at the cap still runs it.